A veterinary clinic's appointment-notes summarizer runs on `claude-opus-4-7` through the Claude API. The freelancer who maintains it hears about Claude Opus 4.8 and tells the clinic to wait a few weeks for the improvements to arrive by themselves.

They will not arrive that way. Anthropic does not change the weights or configuration behind an existing model ID, and an updated version ships under a new ID. Getting Claude Opus 4.8 means editing the ID that the summarizer sends:

```text
before: claude-opus-4-7
after:  claude-opus-4-8
```

Staying on the older ID is not a permanent arrangement either. Every Claude model ID, whether it contains a date or not, has a distinct schedule for deprecation and retirement, so the freelancer tracks `claude-opus-4-7` and `claude-opus-4-8` separately and does not assume that the two share a timeline.